**`team_name` and `mode` on the `Agent` tool (Claude Code)**

`team_name` and `mode` still appear in the input schema of Claude Code's built-in `Agent` tool, as seen in Python Agent SDK messages, but both are deprecated and ignored. `mode` lists permission-mode values such as `"acceptEdits"`, `"bypassPermissions"` and `"plan"`, yet supplying one changes nothing. The permission mode of a subagent launched by the tool is decided by the subagent inheritance rules instead.